Before touching production, an engineer at a courier firm writes a "go back" checklist for the route-notes agent. The firm is leaving release 0.15.0, and he has copied every command from instructions written for the newer release.

Those commands need the names of the release that he returns to. In self-hosted Claude Managed Agents, two names changed at different points:

| Rolling back to | Current name | Name to use |
| --- | --- | --- |
| 0.15.0 or earlier | Compose service `cma-server` | `cma-onprem` |
| 0.14.0 or earlier | Command `cma-server-admin` | `cma-onprem-admin` |

For a rollback to 0.15.0, only the first row applies: his checklist uses `cma-onprem` for the Docker Compose service and keeps `cma-server-admin` for the command. A team rolling back to 0.14.0 or earlier needs both older names.